If a newly promoted version of an Agent Skill fails its evaluations in production, the response is to go back at once to the last version known to be good. That move depends on preparation: the organization keeps the prior version available as a fallback when it releases a new one. Retaining the earlier version and reverting without delay together make up the rollback plan for enterprise Skills.